**A tool call can wait on the client with no idle event**

Consider a Claude Managed Agents client that answers tool calls only after the session reports that it has gone idle. If the session uses async tools, that client can leave a call unanswered, because a call may be waiting for the client's response without any idle notice being sent. The event such a loop depends on is `session.status_idle`, and under async tools its absence does not prove that the client owes nothing.